The memory tool, Claude's client-side tool for storing and retrieving information across conversations, is supported through the Messages API on seven platforms:

- Claude API
- Amazon Bedrock
- Amazon Bedrock (bedrock-runtime)
- Claude Platform on AWS
- Claude Models on Google Cloud (Anthropic managed)
- Claude Models on Google Cloud (Google managed)
- Microsoft Foundry

Its status is stable on each of these platforms, and it works with all models.